# Self-check: model IDs for Claude Fable 5.2 and Claude Mythos 5.2

Decide whether each statement about Messages API migrations is true or false, then read the explanation.

**1. "After changing `claude-fable-5-1` to `claude-fable-5-2`, traffic counts against the old rate limit."**
False. The model name change is right, but Claude Fable 5.2 is limited separately from the rate limit shared by Claude Fable 5.1 and Claude Fable 5. Check the new limit ahead of moving production load.

**2. "Any Claude API customer can call `claude-mythos-5-2`."**
False. Claude Mythos 5.2, the counterpart to Claude Fable 5.2, is offered only to organizations verified through Anthropic's verification programs. The Cyber Verification Program is one example. Confirm access first and switch IDs afterward.

**3. "A Claude Mythos 5.2 executor can use Claude Fable 5.2 as its advisor."**
True. In the advisor tool, which is in beta, the executor runs the request and the advisor is a second model named in the tool definition. Both `claude-fable-5-2` and `claude-mythos-5-2` are valid advisors for either 5.2 executor.

**4. "A Claude Fable 5.2 executor can keep its Claude Mythos 5.1 advisor."**
False. That pairing returns a 400 error, and so does a Claude Fable 5.1 advisor. Update the advisor's `model`.

**5. "A conversation upgraded from `claude-mythos-5-1` to `claude-mythos-5-2` loses its earlier reasoning."**
False. Claude Mythos 5.2 can read the thinking blocks that Claude Mythos 5.1 wrote.

**6. "Rolling that conversation back to Claude Mythos 5.1 produces an error because of the newer thinking blocks."**
False. Claude Mythos 5.1 cannot read Claude Mythos 5.2's blocks, but the API drops them and completes the request.